**Q: Isn't Claude Desktop all or nothing? If we turn it on, doesn't everybody get chat, Cowork, and Code at once?**

It isn't all or nothing. In Claude Desktop on AWS, Google Cloud, and Microsoft Foundry, chat, Claude Cowork, and Claude Code each have their own policy key, a separate admin setting for each surface, so you decide who gets what and when. Anthropic's June 22, 2026, example gives non-technical teams chat and Claude Cowork, gives engineering Claude Code, and then broadens access as teams adopt each surface. Your organization's hard-deny rules apply across every tab.